**Who executes an `mcp_tool_use` block that has no output, me or the API?**

*I assumed that anything unanswered in a Claude response was mine to run.*

This one belongs to the Messages API. A `server_tool_use` block (a server tool call) or an `mcp_tool_use` block (an MCP connector call) can arrive without a result, and the API runs that call when you send the next request.

To spot the case, take the block's `id` and look through the later blocks of the same response. If none has a `tool_use_id` equal to that `id`, the call has no result yet. In a loop that uses async tools, read the response's `stop_reason` next, because it decides what the following request should contain.